# Briefing: the controls around a hold in the legal-hold skill

The `legal-hold` skill in the litigation-legal plugin of Anthropic's claude-for-legal repository places checks at the points where a legal hold (an order to preserve material) can create risk. The main risk is spoliation, the loss or destruction of evidence.

**Before a notice goes out.** The skill directs Claude to end the in-chat preview with a send gate note, which is stripped from the version custodians see. It reads in part: "A licensed attorney reviews, approves, and issues. Do not distribute this draft unreviewed." Two reasons are given: the company will be judged on the resulting preservation obligations in any later spoliation argument, and the notice may itself be discoverable.

**While it circulates.** Under the default template, recipients check with the legal contact before showing the notice to direct reports or IT. They remain free to talk about the underlying business matter as work demands, but not about the notice, the litigation or legal strategy.

**Before it ends.** The `--release` mode, usually run at matter close, first confirms that no appeal is pending, that reopening is unlikely, and that limitations periods on related claims have run. Custodians may delete once released, so bad timing creates spoliation exposure.

**When a non-lawyer is operating.** If `## Who's using this` in the plugin's `CLAUDE.md` shows the Role as Non-lawyer, the skill asks about attorney review of the release. Absent review, it drafts a one-page attorney brief on matter status, why release is proposed now, related-claim, appeal and statute-of-limitations exposure, custodian impact, possible failures and questions to raise. An explicit yes is required before the release notice is sent.